"How do I make my slash command actually draw on the standards I packaged?" a technical writer asks while building his first Claude Code plugin.

The command names the skill in its prompt text. The `document-api.md` example in the command-development skill of the plugin-dev plugin (anthropics/claude-plugins-official) invokes a skill called api-documentation-standards with one sentence, then lists five requirements for the output:

```markdown
Use the api-documentation-standards skill to ensure:
- **OpenAPI compliance** - Follow OpenAPI 3.0 specification
- **Consistent formatting** - Use plugin's documentation style
- **Complete coverage** - Document all endpoints and schemas
- **Example quality** - Provide realistic usage examples
- **Error documentation** - Cover all error scenarios
```

The writer can copy this shape, putting his own skill's name after "Use the" and his own requirements in the bullets. The general pattern is `Use the [skill-name] skill to ensure [requirements].`